**Q: We switch federation rules on and off for individual workspaces quite a bit. Does the Claude compliance log track that anywhere?**

It does, with a pair of activity types in `GET /v1/compliance/activities`. `platform_federation_rule_workspace_added` means that a federation rule was enabled for a workspace. Its `federation_rule_id` is the rule's tagged ID, and its `workspace_id` is the tagged ID of the workspace where the rule was enabled. The counterpart, `platform_federation_rule_workspace_removed`, means that a federation rule was disabled for a workspace.

The `activity_types[]` filter accepts an array, so one request can cover both:

```
GET /v1/compliance/activities?activity_types[]=platform_federation_rule_workspace_added&activity_types[]=platform_federation_rule_workspace_removed
```

That filter cannot be combined with `exclude_activity_types[]`.